A project manager at an automotive supplier has been told that connecting the company's older, in-house business system should take half a day. Before promising that date, he checks how the Claude for Manufacturing plugin's known-systems registry rates SAP.

The registry assigns each system an access tier and lists two SAP rows. SAP S/4HANA is Tier 3, reached through OData services or BTP. The registry notes no official MCP (Model Context Protocol) server for business data, and API access may need a license tier. On-prem SAP ECC, described as the older estate, is Tier 3 or 4, reached through RFC/BAPI or a read-only database view. Its row warns: "Expect a project, not an afternoon". Neither is among the plugin's supported connectors, so both go through the `custom-connector` skill, and the tiers should be re-verified at build time.